**Finding the outcome of a `fallback_credit_token` in the beta Messages API**

When a non-batch request to the Claude Platform's beta Messages API carries a `fallback_credit_token`, the response always reports the token's outcome, whichever of the two redemption modes applies. Requests without the token get no such report. A batch item is treated differently: the token is accepted and ignored, and no outcome object comes back. The place to look is the `fallback_credit` field of `BetaMessageDeltaUsage`, which holds a `BetaFallbackCreditUsage` or null.

```
BetaMessageDeltaUsage object
  fallback_credit: BetaFallbackCreditUsage or null
```